**I'm usually on my phone when CI breaks, and half my PRs weren't even made by Claude. Can Claude Code still look after them?**

Both cases work by asking in plain language for auto-fix, where Claude watches a pull request and responds to CI failures and review comments. In the Claude mobile app, tell Claude to auto-fix the PR, for example: "watch this PR and fix any CI failures or review comments". For any existing PR, paste its URL into a session and tell Claude to auto-fix it.

The Claude GitHub App must be installed on the repository, and the request fails for a PR that PR Steward is watching. Review any comment-triggered automation beforehand, because Claude's replies can trigger it.